`vm.overcommit_memory` and `ulimit -d` are two memory settings to check on a Linux host before using it for Claude Desktop SSH remote sessions, in which the Claude Code engine runs on the host. With Claude Desktop 18.57950.2 or later, Claude Code may fail to start where `vm.overcommit_memory` is `2`. It may also fail at some `ulimit -d` values under 7 GB.